**Claude's first message in a first Cowork project**

With the project coordinator on and Claude Desktop deployed with the organization's own model provider, Claude writes first in the chat of a user's first Cowork project, unless the user writes before it does. What it writes depends on the project. If there is a goal, files from the computer, or a linked folder, Claude reads the files and then suggests up to four pieces of work or asks what it needs to know. If the project still has only a name a few seconds later, Claude asks what the user would like to start with.